An IT developer at a furniture manufacturer is building an internal dashboard that lists staff seats and recent activity for the company's Claude Enterprise organization, which is managed in claude.ai. He already has the key that his chatbot prototype uses to send messages, and he wonders whether to reuse it or look for several different credentials.

The credential he needs is an Enterprise Admin API key. In a Claude Enterprise organization, both the Admin API, which manages things such as members and invites, and the Compliance API, which reads activity records, take this kind of key. Every other API listed on the Enterprise Admin API key scopes page takes it as well.

His prototype's key is a Developer API key, meant for the APIs that call Claude. The Enterprise Admin API key reaches whatever its scopes allow, and it can't call Claude.